Claude Mythos 5.2 thinking blocks belong back in the conversation on every turn, exactly as received. That includes `thinking` blocks that are empty. The blocks are also tied to the account that produced them: the API drops Claude Mythos 5.2 thinking blocks coming from another account. An application that stores conversations and replays them later should send each one through its originating account, or through an account linked to that one.